**Giving Claude the financial files without copy and paste**

Kenji, a freelance photographer, has been pasting rows from his bank statement into a chat a few dozen at a time. All his financial files already sit in one folder, and he would like Claude to read them there.

Cowork, a workspace in Claude, can be given access to that folder. To start a reconciliation:

1. Download Claude Desktop.
2. Start a Cowork session.
3. Select **Work in a folder** in the chat bar and pick the folder with the financial files.

If Kenji prefers to supply only two or three documents, such as the checking account export and his chart of accounts (the list of accounts in his books), he can use the **+** button to add individual files instead. Claude reaches local files through Claude Desktop while the app is open, so he leaves it running.